**`~/.bash_profile` for Claude Code with Bash on macOS**

`~/.bash_profile`, not `~/.bashrc`, is where Bash users on macOS add Claude Code's install folder to PATH:

```bash
printf '\nexport PATH="$HOME/.local/bin:$PATH"\n' >> ~/.bash_profile
source ~/.bash_profile
```

Terminal on macOS starts Bash as a login shell. It ignores `~/.bashrc` and reads only the first of `~/.bash_profile`, `~/.bash_login`, or `~/.profile` that exists. If you already have `~/.bash_login` or `~/.profile` but no `~/.bash_profile`, put the line in the existing file and don't create `~/.bash_profile`.